An unfamiliar model name, `claude-managed-agents`, shows up in a per-model chart of flagged messages at a video-editing automation company. The same rows have no reply text, and the developer suspects corrupt data.

The data is as expected. In Enterprise Frontier Safeguards (beta) on Claude Platform, a Transcript is the readable copy of a message in a Safety Case, Anthropic's request to investigate. When `request.model` is `claude-managed-agents`, the message came from a Claude Managed Agents session, and three fields behave differently:

- `response` is `null`.
- `request.metadata.user_id` holds the session's ID (`sesn_...`) in place of the company's own user ID.
- `request.messages` contains placeholder text, and its wording can change.

The developer should branch on that `request.model` value, treat `user_id` as a session ID in those rows, and leave `request.messages` unparsed.